**Q: Someone at a meetup mentioned "Claude as a provider for Apple's framework." What is that, and where does it live?**

They meant Claude for Foundation Models, a Swift package in beta hosted at `github.com/anthropics/ClaudeForFoundationModels`. With it, an app on Apple platforms can use Claude as a server-side language model inside the Foundation Models framework.

The package works by conforming Claude to the framework's `LanguageModel` protocol. As a result, you drive Claude through `LanguageModelSession`, the same session API that drives Apple's on-device model. Calls to `respond(to:)` behave the same way, and so do streaming, guided generation and tool calling. It requires iOS 27, macOS 27, visionOS 27 or watchOS 27, plus Xcode 27, all of which are betas.